**Does Claude Managed Agents work with the Fable and Mythos models? And is there a Haiku in the 5 series that I can pick?**

Yes to both. Claude Managed Agents, which is in beta, supports thirteen Claude 5-series models across five families:

| Family | Supported IDs |
| --- | --- |
| Fable | `claude-fable-5`, `claude-fable-5-1`, `claude-fable-5-2` |
| Mythos | `claude-mythos-5`, `claude-mythos-5-1`, `claude-mythos-5-2` |
| Opus | `claude-opus-5`, `claude-opus-5-5`, `claude-opus-5-6` |
| Sonnet | `claude-sonnet-5`, `claude-sonnet-5-5`, `claude-sonnet-5-6` |
| Haiku | `claude-haiku-5-5` |

It also supports `claude-mythos-preview`. The suffix patterns are not uniform: Fable and Mythos continue with `-1` and `-2`, while Opus and Sonnet continue with `-5` and `-6`. The only 5-series Haiku on the list is `claude-haiku-5-5`.